Building a skill for Claude from nothing, editing or optimizing one that exists, testing it with evals, benchmarking it with variance analysis, and tuning its description so it triggers more accurately are all jobs covered by one skill. That skill is named `skill-creator`. It ships in the skill-creator plugin in the anthropics/claude-plugins-official repository on GitHub, and its instructions live at `plugins/skill-creator/skills/skill-creator/SKILL.md`, where its purpose is summed up as creating skills, improving them and measuring how they perform.